**Why Claude asks before booting another simulator**

If Claude asks before starting one more simulated device, other sessions are using all the running simulators, none came free while Claude did other work, and the Mac has reached roughly one running simulator per 8 GB of memory. The question appears on Claude Desktop v18.35363.0 or later. Two kinds of shut-down simulator get booted at that point regardless: one you named, and one with the device model or iOS version that the task needs. These are the at-limit rules for the iOS Simulator pane, a public beta in Claude Code Desktop on macOS.